**Q: I'm a bit nervous that one very enthusiastic Slack channel will burn through our whole Claude Tag budget. What guardrails exist?**

Claude Tag (beta, Team and Enterprise plans) has two kinds of spend limit, which a Primary Owner or Owner controls from the usage settings in the admin console.

The organization-wide limit is a hard cap on total Claude Tag spend across every channel, and spend can't exceed it. Per-channel limits sit on top of that cap: you can set one on any individual channel, including your enthusiastic one. New channels inherit a default limit.

You also get warning as spend climbs. Threshold alerts notify admins at 75% and again at 95% of any limit, whether organization-wide or per-channel.